Once a week, a Ruby newsletter tool for a choir asks Claude to condense rehearsal updates. After one send failed during a brief server problem, its developer started listing status codes for a home-made "try again" loop.

The Anthropic Ruby SDK already repeats failed Claude API requests. By default it retries up to two times, for three attempts in all, on these failures:

- connection errors
- timeouts
- 408 Request Timeout
- 409 Conflict
- 429 Too Many Requests
- 5xx server errors

The status code doesn't always decide. When a response has an `x-should-retry` header, whose value is `true` or `false`, the SDK follows the header instead of the status. A 5xx response marked `false` is therefore not retried. The developer can drop the loop, and can use the `max_retries` option if two retries is the wrong number.